**Why a new OS account gets no Claude Desktop update at first**

A person who opens Claude Desktop for the first time in a macOS or Windows user account may receive no update until the app has applied its configuration from the organization's own bootstrap server, which requires signing in if that server demands it. The wait is per OS account, and it begins again when the administrator moves the configuration endpoint to a different host. After checks have started, a sign-out leaves them running. This behavior applies where machine-wide device management sets `bootstrapUrl` to a server that the organization hosts.